**Q: Claude Security reported an attack that can't happen the way we deploy this app. Why did it get that wrong, and what should I do?**

Claude writes each project's threat model from your code, and the threat model is what it uses to decide what to flag and how to rate it. Code doesn't show everything, so the threat model can miss deployment context and patterns your company has accepted.

Open the project's chat, explain why the finding is wrong, and ask Claude to update the threat model. For example: "This endpoint isn't reachable from the internet, so the attack in this finding can't happen. Please update the threat model." Claude Security is in beta for users on Enterprise plans.